A product marketer helping with outbound wants to send a stranger on LinkedIn a one-page PDF, a link to book a demo and a short summary of pricing, all in her first note. The Common Room plugin, a partner-built plugin in Anthropic's knowledge-work-plugins repository, advises against each of those in the formats guide of its compose-outreach skill. A first LinkedIn message should contain no attachments and no links. It should also carry no sales case; the guide's wording is "No pitch — just open a door". So the PDF, the booking link and the pricing summary all stay out. Her first note instead mentions what she noticed about the person, says briefly why she is writing and softly invites a reply, within the guide's cap of 300 characters.